Each time it starts, the pane of Claude for Microsoft 365 (an early access Office add-in in Claude for Government) loads Microsoft's `office.js` library, so devices need to reach the Microsoft host that serves it. That host is `appsforoffice.dod.cdn.office.net` when the add-in's manifest file was downloaded with `?officecdn=dod`, `appsforoffice.gcch.cdn.office.net` with `?officecdn=gcch`, and `appsforoffice.gcc.cdn.office.net` with `?officecdn=gcc`. A download with no such parameter leads to `appsforoffice.microsoft.com`. The deciding value is the `?officecdn=` parameter on the manifest address.